**"Organization settings not available" in the Compliance API**

"Organization settings not available" is the 404 `not_found_error` that the Claude Compliance API returns from `GET /v1/compliance/organizations/{organization_id}/settings`. Its message looks like this:

```text
organization `91012d09-e48b-438e-a489-1bebfd8fa6f9` not found in this organization's hierarchy
```

Three conditions trigger it: your key does not cover the `organization_id`, the `organization_id` is not a valid UUID, or the settings endpoint is not enabled for your parent organization. The body is the same in each case by design, which keeps the 404 from revealing whether an organization exists.